**Let members add plugin marketplaces and Let members add their own plugins**

**Let members add plugin marketplaces** and **Let members add their own plugins** are two switches on the Config page in Claude for Government. Each is off by default. They depend on the app version: both require Claude Desktop 1.37937.0 or later. A member running an older Claude Desktop build can still add marketplaces and plugins, because the switches do not apply there.